**Prefixes for Transcripts and Safety Cases in an EFS bucket**

Five prefixes organize these files in a customer-owned bucket for Enterprise Frontier Safeguards (EFS, in beta) on Claude Platform:

- `transcripts/` holds Transcripts, written by Anthropic.
- `review-cases/`, `review-summaries/`, and `review-notices/` hold Safety Case files, written by Anthropic.
- `review-responses/` holds responses, written by your team.

No Anthropic role can write, change, or delete what is in `review-responses/`.